Months ago, Tomás added an API key to his shell setup for a hobby chess-commentary script. Now he is building a recipe app on the Claude API. He signs in with the `ant` command-line tool, yet his new code doesn't seem to be using that sign-in.

The old variable explains it. After `ant auth login`, both the Anthropic SDK and the `ant` CLI pick up the sign-in credentials automatically, with one exception: when the `ANTHROPIC_API_KEY` environment variable is set. In his shell it still is.

He clears the variable for the session:

```bash
unset ANTHROPIC_API_KEY
```

With it gone, his sign-in applies and the code needs no credential argument. In the Python SDK, the client is created like this:

```python
import anthropic

client = anthropic.Anthropic()
```